A consultant would rather assemble her skill's comparison file by hand than have the usual script generate it. She needs to know what structure the results page will accept and in which order to list the versions being compared.

The skill-creator skill in Anthropic's claude-plugins-official repository normally creates `benchmark.json`, the summary of pass_rate, time and tokens per configuration, through `scripts.aggregate_benchmark`. When the file is generated manually, the skill points to `references/schemas.md`, which gives the exact schema that the viewer expects.

There is also an ordering rule: put each with_skill version before its baseline counterpart. The baseline is the comparison run on the same prompt. For a new skill that means no skill at all, and for an existing skill being improved it means a snapshot of the old version.